Sending a message to `claude-opus-5-6` looks the same whether or not a Python client on Google Cloud uses Workload Identity Federation; the difference is in how the client is built. It needs a provider function that returns a Google identity token (here `fetch_google_identity_token`) plus the federation rule, organization, service account and workspace IDs. The Anthropic Python SDK bundles these in `WorkloadIdentityCredentials`, supplied through `credentials`:

```python
import os
import anthropic
from anthropic import WorkloadIdentityCredentials

creds = WorkloadIdentityCredentials(
    identity_token_provider=fetch_google_identity_token,
    federation_rule_id=os.environ["ANTHROPIC_FEDERATION_RULE_ID"],
    organization_id=os.environ["ANTHROPIC_ORGANIZATION_ID"],
    service_account_id=os.environ["ANTHROPIC_SERVICE_ACCOUNT_ID"],
    workspace_id=os.environ.get("ANTHROPIC_WORKSPACE_ID"),
)
client = anthropic.Anthropic(credentials=creds)

message = client.messages.create(
    model="claude-opus-5-6",
    max_tokens=1024,
    messages=[{"role": "user", "content": "Hello from GKE"}],
)
```